**Q: When would someone skip RTMS and build a Zoom Meeting SDK bot?**

The Zoom plugin in Anthropic's knowledge-work-plugins repository points to a Meeting SDK bot for interactive bots, recording and moderation. Its RTMS example lists four reasons to choose one over an RTMS (Real-Time Media Streams) bot: you need to interact with the meeting through chat or reactions, you need local recording control, you want to be visible in the participant list, or you are processing your own meetings. The first three follow from how the plugin describes an RTMS bot, which is invisible and read-only, cannot interact, and has no recording control.